A freelance developer had Claude working through a browser task on a vendor's dashboard when the page asked for her API key, the secret string that identifies her account to a service. She was about to paste the key into the conversation and wondered whether there was another place to put it.

Anthropic's Claude changelog answered that question on Dec 18, 2026. During a browser task, users can now enter PINs and API keys in a secure form instead of the chat. She types the key into the form rather than pasting it as a message, and the browser then fills it in on the page.

The option applies to the built-in browser in Claude Cowork, Claude in Chrome, and the cloud browser. At the time of the announcement it was rolling out on Pro, Max, and Ultra plans, and on eligible Team and Enterprise plans.